D&B Hoovers, a connector in the Claude marketplace, has seven uses named in its listing. Users can research accounts, identify decision makers and analyze buying signals. They can also map corporate hierarchies, uncover industry and competitor insights, and monitor business changes. The last use on the list is preparing for customer conversations.